A pull request for a veterinary appointment scheduler adds the team's Claude secret to the Java launch command as a `-D` flag. The reviewer is uneasy, and is also unsure which setting the secret belongs in.

The Anthropic Java SDK has two credential options, and neither has a default value.

| Credential | Builder method | System property | Environment variable |
| --- | --- | --- | --- |
| Developer API key | `apiKey()` | `anthropic.apiKey` | `ANTHROPIC_API_KEY` |
| Access token | `authToken()` | `anthropic.authToken` | `ANTHROPIC_AUTH_TOKEN` |

An access token is, for example, one issued by Workload Identity Federation. The scheduler has a Developer API key, so the first row applies.

The reviewer's concern is justified, since other users of the same computer might be able to read the command line. A credential set outside the code should go in its environment variable, here `ANTHROPIC_API_KEY`. The flag must also be removed, because each system property overrides the environment variable in its row.